**Missing plugins after porting a listing script to PHP**

A plugin listing that was complete with another SDK's list iterator can come out short in PHP if the new loop quits on a small or empty page. In the Claude Enterprise Plugins API, List plugins may return few rows or no rows with more still to come. PHP is the one SDK whose iterators do not allow for this. cURL needs manual paging too, and the CLI lacks the handling under `--format raw`. The hand-written loop passes `next_page` as `page` and ends only when `next_page` is `null`.